**A conversation between two engineers about "required" and "optional" enum fields in the Claude SDKs**

*Priya:* We're moving to Claude API version `2026-10-21`, and some enum types vanished while others stayed. What's the rule?

*Tom:* An enum type is removed when its field is required and can hold only one value. Those fields are constants now. The change covers the C#, Go, Java, PHP, and Ruby SDKs and one flag of the `ant` CLI.

*Priya:* Does the request body look different?

*Tom:* No. The SDK sends and reads the same JSON as before.

*Priya:* Then why does `BetaManagedAgentsBashToolConfigParams.Type` still have an enum in Go v2?

*Tom:* It's optional, and optional fields keep their enums. The required ones take a type from the `shared/constant` package, which is how `TextBlockParam.Type` was typed all along. Nearly all of them are `Type` on a struct under `client.Beta`: Agents, Deployments, Deployment Runs, Dreams, Environments, Memory Stores, Sessions, User Profiles, and Vaults.

*Priya:* Our C# project can't find `BetaPackagesType` after going to v13. I assumed that one was deleted too.

*Tom:* It was renamed. C# also keeps enums on optional properties, `BetaManagedAgentsGlobToolConfigParams.Type` for example, but two of them have new names. `BetaPackagesType` is `Anthropic.Models.Beta.Environments.Type`, and `BetaManagedAgentsBashToolConfigParamsType` is `Anthropic.Models.Beta.Agents.Type`. Swap the name there.

*Priya:* And the CLI flag?

*Tom:* That's `--type` on `ant beta:sessions:resources add`. Its only possible value on that command is `file`, so CLI v2 sends it without being told. Commands that still say `--type file` run as they did, so leave them alone.